# What to write to your vendor after Anthropic approves you

Approval from Anthropic, reached through a software vendor's link to the Verification Portal (Anthropic's site for applying to programs), still leaves work on the vendor's side. The message to send depends on what the company wants for the Claude requests that pass through the vendor's product.

**For the data retention exemption**

The exemption lets Covered Models, the models that require data retention, run under the vendor's legacy zero data retention (Legacy ZDR). It requires the vendor to have Legacy ZDR and to have completed its own steps with Anthropic, and it excludes Cyber Verification Program requests. The company accepts no terms for it.

> Anthropic has approved our company. Please move our requests, and tell us when that's done.

The second sentence matters because the exemption takes effect only after the vendor moves the requests.

This message also suits a company whose page reads **You're approved** with **Set up organizations**. The EFS terms are closed to that company, but the exemption remains available where Legacy ZDR applies.

**For Enterprise Frontier Safeguards (EFS)**

EFS is in beta, and requests get it only if the vendor supports it. Unlike the exemption, it requires the company to confirm the program requirements and accept the terms in the portal first.

> We've accepted the EFS terms. How should we set up our bucket and key?

The company holds its own bucket and key. The vendor connects them and switches EFS on in its product. Cloud administrators shouldn't add cloud resources in the Claude Console for these requests.